**Living World Kit Lite for RPG Maker: An Overview**

Living World Kit Lite for RPG Maker is a plugin made by oasis-b and listed in the Claude marketplace on claude.com. It is aimed at game projects built in RPG Maker MV or RPG Maker MZ. According to oasis-b's listing, the plugin lets Claude find the bugs in such a project and show how to fix them. The listing describes it as free and read only.

The listing names six parts of a project that the plugin covers: events, switches, items, maps, the database and plugins. The word "plugins" in that list means the plugins of the RPG Maker project, which are separate from the Claude plugin itself. The listing also says that explanations are given "in the words of the editor," meaning the vocabulary of the RPG Maker editor.

Three kinds of component make up the package. The first is Living World Lite, which runs on the user's computer. The second is a skill named `rpg-maker-project`. The third is a set of five slash commands, so called because each name begins with a slash: `/bug-hunt`, `/explain-map`, `/plugin-audit`, `/trace` and `/world-map`.

The `rpg-maker-project` skill comes with a description of when it should be used. Those cases include a user working on an RPG Maker MV or MZ game, asking how something in the project works, asking why an event, door, quest or switch does not do what they expect, or wanting bugs found.